**The middleware's fallback list versus the `fallbacks` parameter**

The client-side refusal fallback middleware in the Claude SDKs (beta) is configured with its own fallback list. Entries have the same shape as an entry of the `fallbacks` request parameter and are tried in order after a refusal. An empty list turns the middleware off. The shared shape does not make the two combinable: when the middleware handles a request that sets `fallbacks`, the SDK raises an error and nothing is sent.